**`z.toJSONSchema()` and `.model_json_schema()`**

`z.toJSONSchema(schema, { target: "draft-7" })` and `.model_json_schema()` are the calls that generate the `schema` value for the Claude Agent SDK's structured output option. The first belongs to Zod and feeds `outputFormat` in TypeScript; it needs the draft-7 target because the SDK rejects schemas declaring a newer JSON Schema version. The second is called on a Pydantic model and feeds `output_format` in Python.

```typescript
import { z } from "zod";

const FeaturePlan = z.object({ summary: z.string() });
const outputFormat = {
  type: "json_schema",
  schema: z.toJSONSchema(FeaturePlan, { target: "draft-7" })
};
```

```python
from pydantic import BaseModel


class FeaturePlan(BaseModel):
    summary: str


output_format = {"type": "json_schema", "schema": FeaturePlan.model_json_schema()}
```